**Using Claude without leaving an existing cloud account**

A company with an established cloud account may prefer to keep that account, and its billing, when it adopts Claude. Four offerings make this possible. An AWS customer picks between Amazon Bedrock and Claude Platform on AWS. A Google Cloud customer turns to Claude Models on Google Cloud. For a company on Azure, the matching offering is Microsoft Foundry.